Listing the system statuses in Zoom Contact Center uses its own OAuth scope, separate from the one for getting a single status, and its spelling is easy to miss. In the Zoom plugin's `skills/oauth/references/granular-scopes.md` (anthropics/knowledge-work-plugins), the "List system statuses" row has "statues" where a reader would expect "statuses". The exact string is:

```
contact_center:read:list_system_statues:admin
```